**Requirement check: four signs that Claude fits a moderation workload**

Content moderation is the review of user-generated content against an application's rules. The usual alternatives to a large language model (LLM) such as Claude are rules-based filters, traditional machine learning (ML) and human reviewers. Each "yes" to the questions below is an indicator in favor of Claude.

1. **Do decisions have to be both fast and sensitive to meaning?** Bag-of-words models and simple pattern matching frequently struggle with tone, intent and context. People read meaning well, but review takes them time. Claude supplies semantic understanding and returns moderation decisions quickly.

2. **Must similar posts receive similar treatment?** Claude's reasoning allows it to interpret complex guidelines and apply them uniformly. Uniform treatment lowers the risk of inconsistent or biased outcomes, which can wear down the trust of users.

3. **Will anyone ask why a post was moderated?** Claude can produce detailed, coherent justifications for its decisions. If you want to give users or regulators clear explanations, this transparency supports trust and accountability.

4. **Do posts mix words and pictures?** Claude is multimodal: it analyzes and interprets text and images alike, which helps when the different media types need to be evaluated together.

Consider a marketplace where sellers upload a product photo with a description, under a long and detailed listing policy. The fourth question applies because photo and text form one listing. The second applies because every seller should face the same reading of the policy. The third applies if rejected sellers are told the reason.